After adding a second machine to the setup that lets Claude reach a sawmill's lumber inventory, the developer opened the admin page expecting one more trusted certificate. The count hadn't changed, and she suspected a failed registration.

Nothing needs to be missing. On a Claude Enterprise MCP tunnel, the encrypted path from Anthropic to a proxy in the organization's network, an added host uses its first host's certificate authority (CA), the authority that Anthropic verifies the proxy's server certificate against. The second machine brings no CA of its own. To confirm the state of the tunnel, she prints the CA fingerprint of each install and compares those fingerprints with **Certificates** on the tunnel's page in **Organization settings > Tunnels**. Any listed CA that nobody can account for needs follow-up with an Owner.